A developer who does not want to pay for timing can still make progress on a slow Claude API application, because the analysis can continue on estimates. The choice arises because measuring a latency change means real, billed API usage. For a developer who does approve the spend, the advice is to avoid buying more measurement than the question needs and to pick the cheapest timed run that can settle it.